**Anti-pattern catalog for Inference hooks servers**

An AI security server is the HTTPS endpoint that returns allow or deny verdicts for Inference hooks, a feature offered only to Claude Enterprise organizations. Each pattern below can pass a **Test connection** check and still cause trouble in production.

**The freshly minted key**
- *Pattern:* every incoming `POST` gets a new UUID or auto-increment number as the key of its verdict record.
- *Problem:* a delivery that Anthropic retries after a connection failure has no key in common with the original attempt.
- *Replacement:* key verdict records on the `webhook-id` header, which the retry reuses.

**The discarded reference**
- *Pattern:* the server returns a `reference_id` but never saves it.
- *Problem:* denials in the Activity Feed carry that value, and joining them to your records depends on it.
- *Replacement:* persist the `reference_id` together with each verdict you return.

**The scanner code as message**
- *Pattern:* `deny_reason` contains an internal rule label, such as `SCAN-4417`.
- *Problem:* only your team can decode it, and the blocked user learns nothing actionable.
- *Replacement:* state what to change, for example, "Remove the access key from your message and send it again."

**The write-first archive**
- *Pattern:* a server that exists only to archive transcripts commits the frame to storage and then answers.
- *Problem:* the storage write sits inside the round trip that the user is waiting on.
- *Replacement:* return `{"action": "allow"}` right away, and store the frame once the response has gone out.